Sourcing deals against a set of criteria in Cowork is done, once the financial services plugins are installed, with the Skill `/source [criteria]`. Drafting an investment committee memo for a named project uses `/ic-memo [project name]`. For a company profile that fits on a single page, the Skill is `/one-pager [company]`. Output from these Skills is AI-generated financial analysis, so it needs a qualified professional's review ahead of any decision-making.